Sessions too large for the old release's limits end for good on their next turn after self-hosted Claude Managed Agents is rolled back. One limit to carry into the pre-upgrade configuration is the server's current memory limit, if it has one. Docker Compose operators place it on the server's service in the old `docker-compose.yml`, and Kubernetes operators use `server.resources.limits.memory`.